**Finding role ARNs, key and region in the EFS Terraform outputs**

To identify what the seven-role Terraform file creates for a customer-held Amazon S3 bucket in Claude Platform's Enterprise Frontier Safeguards (EFS), look at its outputs:

| Value | Output |
|---|---|
| The bucket | `BucketName` |
| Region of the bucket and key | `BucketRegion` |
| KMS key encrypting the bucket | `KeyArn` |
| Ingest role | `IngestRoleArn` |
| Read role | `ReadRoleArn` |
| Maintenance role | `MaintenanceRoleArn` |
| Media-erasure role | `MediaErasureRoleArn` |
| Verifier role | `VerifyRoleArn` |
| Transcripts role | `TranscriptsRoleArn` |
| Review role | `ReviewRoleArn` |
| Version of the file | `TemplateVersion` |